`client.Messages.Batches.Cancel` is the Claude Go SDK method that cancels a Message Batch, a group of Messages API requests processed asynchronously. It takes three arguments: a context, the batch ID, and an `anthropic.MessageBatchCancelParams` struct. That third argument is supplied even when none of its fields are set.

```go
canceled, err := client.Messages.Batches.Cancel(ctx, batch.ID, anthropic.MessageBatchCancelParams{})
if err != nil {
    log.Fatal(err)
}
```

Here `batch` is the object returned earlier when the batch was created.